**Q: A tool call in my Claude Managed Agents session is paused with `evaluated_permission == :ask`. What do I send from Ruby to let it proceed, and which id does it want?**

Send a `user.tool_confirmation` event to the session. Its `tool_use_id` is the `id` of the tool-use event itself, meaning the `:"agent.tool_use"` or `:"agent.mcp_tool_use"` event that paused. Its `result` is one of two strings, `"allow"` or `"deny"`. With `event` holding the paused call:

```ruby
client.beta.sessions.events.send_(
  session.id,
  events: [{
    type: "user.tool_confirmation",
    tool_use_id: event.id,
    result: "allow"
  }]
)
```

To refuse the call, put `"deny"` in `result`. Mind the trailing underscore on `send_`, which is how the Ruby SDK names this method in its `client.beta` namespace.